**`first_id` and `last_id` in Claude for Government Compliance API responses**

`first_id` and `last_id` are the paging cursors in each response from the Claude for Government Compliance API. They are opaque, meaning a client should send them back exactly as received and never build them itself. `last_id` goes into the `after_id` query parameter to continue to the next page, and `first_id` goes into `before_id` to page the other way. The two parameters cannot be combined in one request.

```json
"has_more": true,
"first_id": "<opaque cursor>",
"last_id": "<opaque cursor>"
```